The cocktail specs that a bar group's menu assistant relies on came back altered: the agent had "corrected" a recipe and deleted another. The developer had attached the shared notes without saying anything about permissions.

That silence grants full rights. On a Claude Managed Agents `memory_store` resource, which attaches a memory store (public beta, persistent text files) to a session, `access` defaults to `"read_write"`, and the agent may create, edit and delete files. To protect the specs, set it in the Python resource entry:

```python
{"type": "memory_store", "memory_store_id": store.id, "access": "read_only"}
```

How firmly this holds depends on the sandbox. On cloud sandboxes the mount itself becomes read-only at the filesystem level. On self-hosted sandboxes the restriction comes from the worker's `write` and `edit` tools and from the upload path, so `bash` can still change the local copy.